**One retention problem, two status codes**

Error handling on the Claude API should expect two responses when an organization's or workspace's retention configuration falls short of what a Covered Model requires (30-day retention, unless the organization qualifies for zero data retention). A request to Claude Mythos 5.2, 5.1 or 5 fails with a 404 `not_found_error`, which can also indicate missing access to the model. A request to Claude Opus 5.6 or to Claude Fable 5.2, 5.1 or 5 fails with a 400 `invalid_request_error` reading "In order to access this model, your organization or workspace must have data retention enabled."